# True or false: test your grasp of Claude Tag domain entries

Judge each statement before reading the verdict. A domain entry is an allow or block rule for named hosts, stored in a Claude Tag Bundle that is attached to channels or workspaces. The Claude Tag API that manages entries is a beta open only to Claude Enterprise organizations.

**1. A block in the workspace's Bundle holds in every channel.**
False. When several entries or credentials match, a channel's Bundles rank ahead of its workspace's, so a channel's Bundle can allow the host again. Keeping a host blocked everywhere means checking every Bundle.

**2. When an allow and a block match at the same level, the block wins.**
True. That advantage applies within one level only.

**3. A block entry that lists only hosts covers port 443 alone.**
False. An entry created in Python with `match={"hosts": ["uploads.example.com"]}` and `action={"type": "block"}` matches every port, method, and path by default.

**4. That same block entry guarantees that Claude can't reach the host.**
False. Opening a page with Claude's fetch tool is one way of reaching a host that it doesn't stop. Look up the requests that domain entries don't cover before depending on it.

**5. A service that needs a password requires both a credential and an allow entry.**
False. The credential is enough, since requests that it matches need no domain entry.

**6. The domain list shows every host that a Bundle opens.**
False. Hosts that credentials allow are absent, so an audit has to read the credentials as well.

**7. Anything in the list can be deleted through the API.**
False. The list includes entries added in claude.ai, and some entries can be read-only, which the API can neither update nor delete.